Tomás runs IT for a small architecture practice that already has an agreement with Anthropic. He wants to configure the desktop app himself and has been comparing cloud vendors, believing that he needs one in the middle.

He doesn't need one. Claude Desktop on third-party (3P) mode sends model inference through a provider that the customer configures, and the Anthropic API, also called the Claude API, is one of the supported choices despite the "third-party" name. When Tomás configures the Anthropic API as the provider, inference billing and data terms fall under the practice's Anthropic agreement. Anthropic also processes the conversation data under that same agreement. When a partner asks which document covers the cost of model usage and the handling of staff conversations, Tomás can point to the Anthropic agreement for both.